**Q: I told Claude Fable 5.2 to answer directly without deliberating. It still thinks. Should I word it more forcefully?**

Change the effort level instead. In Anthropic's testing, an instruction to answer directly without deliberating didn't stop Claude Fable 5.2 from thinking at `medium` effort and above, so what you're seeing matches the tested behavior if you're running in that range. For this model, the recommended way to reduce thinking is lowering `effort`, the Claude API parameter that guides thinking depth, in place of adding a prompt that asks it to think less.